A database column declared as a strict, non-null enum rejects one row every night. It belongs to a telecom's service catalog, which imports the company's Claude organizations and records what kind each one is.

The import reads `organization_type` from the Compliance API's List organizations response (`GET /v1/compliance/organizations`). Three values have a defined meaning:

- `claude_enterprise`: a claude.ai organization on the Enterprise plan
- `claude_team`: a claude.ai organization on the Team plan
- `claude_platform`: a Claude Console organization

The rejected row most likely carries `null`, which the field holds for an organization of any other kind, such as a claude.ai organization on another plan. The column must allow for that case. Anthropic can also add values, so the importer should map any string it does not recognize to the same outcome as `null` instead of failing.